**Decision guide: where does a Claude beta name go?**

A beta name is the exact string that enables an experimental Claude feature. The string stays identical across the platforms that accept it, although a given platform may not accept every beta. What varies is where the name is placed.

**Are you calling through a client SDK?** Pass it through `betas`. The equivalents are `Betas` in C# and Go, `.addBeta()` in Java and `.add_beta()` in Rust. The SDK produces the `anthropic-beta` header from what you pass.

**Are you using the CLI?** Use `--beta`. For two features, `--beta feature1,feature2` and `--beta feature1 --beta feature2` both work.

**Are you writing the request yourself?** The answer depends on the platform:

| Platform | Location of beta names |
| --- | --- |
| Claude API | `anthropic-beta` header |
| Claude Platform on AWS | `anthropic-beta` header |
| Claude Models on Google Cloud (Anthropic managed) | `anthropic-beta` header |
| Claude Models on Google Cloud (Google managed) | `anthropic-beta` header, with only one such header read |
| Claude in Microsoft Foundry | `anthropic-beta` header |
| Claude in Amazon Bedrock (`bedrock-mantle` endpoints) | `anthropic-beta` header |
| Amazon Bedrock InvokeModel API | `anthropic_beta` array in the request body |

InvokeModel is the exception in this table. Each beta gets its own array element, for example `"anthropic_beta": ["feature1", "feature2"]`. In the header form, several names share one header and are separated by commas.